A developer prototyped an inventory forecasting agent on the Claude API. It launches background jobs across many agents and asks a stronger model to check its approach. His company plans to deploy on Amazon Bedrock, and he expects to copy the configuration over unchanged.

That copy won't work. Claude Managed Agents multiagent orchestration is in beta on Amazon Bedrock, but an agent's `multiagent` block there takes the `coordinator` type only. The `multiagent_20261001` type isn't offered, and neither are advisor models, which an agent consults mid-turn for guidance.

A `coordinator` agent can delegate to subagents that the developer lists. It can't define subagents itself or start workflow runs, which are programs that run many agents in the background. On Bedrock he would redesign around listed subagents with no advisor. The Claude API, Claude Platform on AWS, and Claude Models on Google Cloud (Anthropic managed) carry no such restriction.